`ANTHROPIC_API_KEY` and `ANTHROPIC_AUTH_TOKEN` are environment variables to unset when a workload meant to use Workload Identity Federation (WIF) with Idira Secure Workload Access gets replies from Claude without any exchange showing on the Claude Console's Authentication events tab. That combination means the Anthropic SDK authenticated with another credential and did not trade the workload's JWT-SVID identity token for an access token. After unsetting both variables, run the Claude API call again.